An IT administrator gets a ticket: one developer can't rearrange the workspace or find a terminal in the Code tab, though colleagues can. The team uses a mix of Macs and Windows PCs.

The app version is worth checking first. The pane layout, terminal, file editor, and view modes in the Code tab require Claude Desktop v1.2581.0 or later, and the update path depends on how the app was installed:

* On macOS, open **Claude > Check for Updates…**.
* On Windows, open **Help > Check for Updates…**.
* For a Microsoft Store install, update in the Store.

This developer's copy came from the Microsoft Store, so the administrator updates it there.